Before opening an internal test-case generator to the QA staff of an elevator company, a developer writes a preflight list. One goal on it reads: be able to go back and look over what was sent, from the very first request.

In a workspace with Enterprise Frontier Safeguards (EFS), in beta on Claude Platform, that depends on the Compliance API, which records activity. Check that it's on before sending requests, and keep it on. Requests sent while it's off have no Transcript, so the team can't review them later.

Accepting the EFS terms turns the Compliance API on for the organization, but confirm the setting anyway as a preflight item ahead of any traffic. To receive the Transcripts in your own bucket, also select the bucket under **Safety Case and Transcript storage** on the Claude Console's Data retention page.